videosdk-linux-qt-quickstart and videosdk-linux-gtk-quickstart are the two quickstart templates that the Zoom plugin's video-sdk/linux skill names for Zoom Video SDK for Linux applications that require a graphical user interface. The Qt template is at https://github.com/tanchunsiong/videosdk-linux-qt-quickstart and is the one the skill marks as recommended. The GTK template is at https://github.com/tanchunsiong/videosdk-linux-gtk-quickstart. The skill is part of the partner-built Zoom plugin in the anthropics/knowledge-work-plugins repository.